**Billing a client whose work is only partly in projects**

A firm on Claude Enterprise bills each client for Claude usage, but some client work happens in loose chats and sessions. Counting project tags alone would leave that work unassigned, so the firm includes chat and session tags in its Usage and Cost Analytics API report, a beta capability for eligible organizations. The same kind of report reveals who has usage that no department owns. Had the firm wanted a count of project tags and nothing more, a report by project tag would be the one to run.